**`CLAUDE_CODE_ENABLE_SHARE_BUNDLE`**

`CLAUDE_CODE_ENABLE_SHARE_BUNDLE` changes where Claude Code's `/share` command puts its report. Set to `1`, it makes `/share` save the report, together with the whole session transcript, to a local archive under `~/.claude/feedback-bundles/` instead of sending the report to Anthropic. It requires Claude Code v2.1.299 or later. The variable cannot re-enable `/share` when an organization's policy has turned the command off.

```bash
export CLAUDE_CODE_ENABLE_SHARE_BUNDLE=1
claude
```